`role_ids`, the read-only list of RBAC (role-based access control) Role IDs on the Anthropic Terraform provider's `anthropic_rbac_group` resource, can come back as `null`. A `null` value means that role data was temporarily unavailable. It does not say that the group has no roles, so a retry is needed to tell this case apart from an empty list.